Four needs in spreadsheet work each got a named feature when Claude's spreadsheet tool became generally available: refreshing connector data without another export, testing scenarios in a model, getting a chart by describing it, and being guided through a large sheet. In that order, Anthropic's changelog calls them connected sheets, dynamic sheets, custom visuals and walkthroughs. All four are part of Claude Sheets.